**Q: Surely any cookie from an outside company on Anthropic's websites is optional? I thought "necessary" meant Anthropic's own cookies.**

That assumption is wrong. Anthropic's necessary cookies, which provide the basic functionality of its Services and cannot be refused, include cookies from five third parties: Stripe, Cloudflare, Google, Intercom and YouTube.

Several of them are for security. Stripe sets `__stripe_mid`, which lasts 1 year. Cloudflare sets two: `__cf_bm`, with a lifespan of 30 minutes, and `cf_clearance`, with a lifespan of 1 year. Google contributes various functionality and security cookies on the google.com domain, with various lifespans. Whether a cookie can be refused follows from its category in Anthropic's list, and being third party does not keep it out of the necessary category.